**Zoom Meeting SDK for Windows DLLs**

`zVideoUI.dll`, `zVideoApp.dll` and `zVideoAppFrame.dll` are the Zoom Meeting SDK for Windows libraries responsible for core video rendering. `avcodec_zm-59.dll`, `avutil_zm-57.dll` and `swscale_zm-6.dll` are FFmpeg decoders. `clDNN64.dll` and `mkldnn.dll` are Intel DNN libraries that support AI features such as background blur. The partner-built Zoom plugin in anthropics/knowledge-work-plugins lists these eight files, in these three groups, as the SDK DLLs relevant to the Custom UI architecture.